Users on Claude Enterprise who are not yet provisioned get locked out when single sign-on (SSO) is enforced too early, for example in the middle of a Claude Cowork rollout, and they have no way back in on their own. Prevention is a matter of timing: finish and test the groups, the mappings and the roles in role-based access controls (RBAC), then enforce. After a lockout, recovery usually depends on an Owner who can still sign in and turn off "Require SSO for Claude". Failing that, the organization needs to contact Support.